Every morning at six, a script in a brewery-management app sends the same batch of recipe sheets to Anthropic again. The developer wrote it on the assumption that stored documents vanish overnight, once the previous day's conversations are over.

That assumption does not match how Claude's Files API retains content. A file uploaded to `/v1/files` persists until one of two events occurs: it is explicitly deleted, or it reaches its configured expiration. This rule accompanies the Files API's "Not eligible" status for zero data retention.

The developer can drop the morning job, upload each recipe sheet once, save the returned `file_id`, and refer to it in a `document` block of each Messages API request. A fresh upload is needed only when a sheet changes, has been deleted or has expired. The copies from earlier mornings are still stored unless they were deleted or expired, and deleting them is free.